**What the product switches in Claude for Government do not do**

The **Claude Desktop**, **Claude Code**, and **Claude for Microsoft 365** switches on the Claude for Government **Config** page turn applications off. They do not turn accounts off, and they are not a security boundary. An administrator who needs to cut one member off from everything at once should deactivate that member's account instead of relying on these three switches.